**A quick check from the terminal**

During a handover, Sofia, a site reliability engineer, is asked when the on-call channel's Claude access setup last changed. She is already in a shell and wants a one-off command instead of a program.

The setup is a Claude Tag Bundle, a named set of access that Claude can use in a Slack channel or workspace. The Get Bundle endpoint in the Claude API's beta organization API can be called with curl. Sofia sets `BUNDLE_ID` to the Bundle's identifier, which starts with `capp_`, and `ANTHROPIC_API_KEY` to her key:

```bash
curl https://api.anthropic.com/v1/organizations/claude_tag/bundles/$BUNDLE_ID \
    -H 'anthropic-version: 2026-10-21' \
    -H 'anthropic-beta: experimental-claude-tag-2026-10-21' \
    -H "Authorization: Bearer $ANTHROPIC_API_KEY"
```

The API key travels as a Bearer token in the `Authorization` header. A 200 response includes `updated_at`, `display_name`, and `instructions`. It does not include what the Bundle grants.